Wanting to be helpful, a developer on a meeting-minutes tool added a comment field to the findings that he uploaded for Anthropic on Tuesday morning. By Wednesday afternoon, the request still isn't marked finished.

The request is a Safety Case in Enterprise Frontier Safeguards (beta). When its `status.type` is still `open` a day after the response file was written, the step to take is checking the file against the validity rules and overwriting it. Anthropic doesn't report invalid files. Here the comment is the fault, because undefined fields aren't allowed. The replacement at `review-responses/rvc_01Hq3Zt8KpWv5NcR2yLbXs7D.json` (Amazon S3 path) drops it:

```json
{
  "schema_version": 1,
  "case_id": "rvc_01Hq3Zt8KpWv5NcR2yLbXs7D",
  "submitted_at": "2026-11-25T16:02:10Z",
  "determination": "no_violation"
}
```

Other rules that he should check include a file name matching `case_id`, plain JSON of at most 256 kB, no byte order mark, no repeated key, and the bucket's default encryption.